Authors need to understand what is wrong with their analysis without being put on the defensive. Feedback that does this is specific about the required corrections and supportive about the way to make them. After checking a manuscript against its data in Claude.ai, a user can get such feedback from Claude with a prompt like: "Turn these statistical problems into helpful reviewer comments that are clear about what needs correcting but encouraging about how to fix it."